# Worked example: reading trace delivery health for an Anthropic telemetry destination

In the Anthropic Terraform provider's `anthropic_telemetry_destinations` data source, `items.delivery_health.traces` reports the most recent results of delivering spans to a destination. It has three fields: `last_error`, `last_error_at` and `last_success_at`. Suppose a destination goes through the four stages below.

**Stage 1: nothing delivered yet.** All three fields are null. `last_success_at` stays null until a delivery succeeds, and the two error fields stay null until one first fails.

**Stage 2: a delivery times out.** `last_error` reads `timeout` and `last_error_at` holds the time of that failure.

**Stage 3: a different failure follows.** `last_error` now reads `HTTP error (status 503)`, and `last_error_at` moves with it, since the two always change together.

**Stage 4: a delivery succeeds.** `last_success_at` is set, but `last_error` still reads `HTTP error (status 503)`, because success doesn't clear the error fields. Comparing times settles the matter: `last_success_at` is later than `last_error_at`, so a delivery has succeeded since that failure.

Other example messages are `temporary DNS failure`, `TLS failure`, `connection failure`, `invalid address` and `redirect (status 301)`. One of them has two meanings: `invalid address` appears both when the hostname doesn't exist and when the address isn't publicly routable.

The message carries limited detail. In stage 3 it gives the status code, but it never includes the endpoint's response body, a header value, a network address, or TLS details. For the likely cause of each error, Anthropic points to its OpenTelemetry export guide.